Suppose a lookup of one plugin version succeeds and most of the record is populated, but `release_notes`, `components`, `description`, `manifest_version`, and `display_name` all read `null`. The Claude Enterprise Plugins API normally answers this way when it cannot use the key that encrypts those five fields. Rather than rejecting the read or list, it blanks them and returns everything else unchanged. The condition behind this partial response is an unavailable customer-managed encryption key.